**Q: Claude Fable 5.2 rejected `tool_choice` of type `tool`. I figure I can pass just one tool and use `any` as a workaround?**

That request fails the same way. Both `any` and `tool` are forced calls, and the Claude Messages API returns a 400 error for either type on these models:

- Claude Fable 5.2 and Claude Fable 5.1
- Claude Mythos 5.2 and Claude Mythos 5.1
- Claude Opus 5.6 and Claude Opus 5.5
- Claude Sonnet 5.6 and Claude Sonnet 5.5

With any of the eight, leave `tool_choice` at its default, `auto`, and write in the prompt when the tool should be used, for example "Call `get_weather` whenever the user asks about current conditions." Claude Fable 5.2 might still answer without the tool, so check the response for a `tool_use` block.